**If I put a $5 budget on a Managed Agents deployment, is that $5 shared across everything it launches?**

It is applied session by session. In Claude Managed Agents (beta), a deployment accepts the same budget that a session does and applies it to each session it starts. The value has the usual form, with the amount in whole US cents:

```json
{"type": "limit", "max_list_cost": {"amount": "500", "currency": "USD"}}
```

With that setting, every session the deployment starts carries a $5 ceiling on its list cost, meaning its consumption priced at public list rates. Each one behaves like any budgeted session: new model requests stop at the cap, a request in flight still completes, and the session goes idle with `stop_reason` `budget_reached`.